A concert-ticket finder's test runner logs every seat search as one combined object, with the query and the response side by side. Its developer would like the built-in adapter of Claude Platform's hillclimb report, the code that loads run data for rendering, to pick these traces up.

That adapter reads `traces/<id>.json` directly as a `Turn[]` list. Because the file is taken as-is, the combined object has to be written as two entries: `{role: "tool_call", name, content}` for the call and `{role: "tool_result", content}` for what came back. A file such as `traces/case-17.json` would contain:

```json
[
  { "role": "user", "content": "Two seats for Friday's jazz night?" },
  { "role": "tool_call", "name": "search_seats", "content": "{\n  \"count\": 2\n}" },
  { "role": "tool_result", "content": "{\n  \"row\": \"F\"\n}" },
  { "role": "assistant", "content": "Row F has two seats together." }
]
```